**Cloud inference providers: terms for self-hosted Managed Agents model calls**

Amazon Bedrock, Claude Models on Google Cloud (Google managed), and Microsoft Foundry can each serve as the inference provider, the service that answers model calls, for self-hosted Claude Managed Agents. With Amazon Bedrock or Claude Models on Google Cloud (Google managed), your organization's agreement with that cloud provider applies, including its data retention terms. With Microsoft Foundry, Anthropic's data use terms apply to the calls under both hosting options, and Microsoft's terms also apply to your use of Foundry.